About half the tokens of an attached PDF, on average: that is the cost claimed for having Claude read a PDF's text from a link instead of receiving the file as an attachment. The claim comes from the listing for PDF Token Saver, a plugin in the Claude marketplace on claude.com. With it, a person supplies the PDF's link along with a question, and Claude works from the document's text.